**JAKALA's campaign work before and after Claude: a comparison**

JAKALA's Activation business runs media, campaign, and engagement delivery for global clients. The figures below are those reported in Anthropic's case study of JAKALA. The "hybrid agent model" pairs Claude-based agents with human teams.

| Measure | Before | With Claude |
|---|---|---|
| Campaign-optimization cycle | 5–7 working days | Under 24 hours on accounts running the hybrid agent model |
| Senior time | Senior planners on multi-market accounts spent 40 to 60 percent of the week assembling data, building reports, and stress-testing hypotheses | ~70% of senior team time redirected from data assembly, reporting, and other systematic work to higher-judgment client work |
| Shipping a production agent | A quarter for the first agent | Weeks |

Two further results are reported as changes only. Overall team productivity rose by about 30%, and client satisfaction scores on hybrid-managed accounts rose 35–40%, measured through structured client feedback cycles.

The method changed along with the numbers. In the old loop on a complex multi-channel account, staff pulled data from 8 to 12 systems, consolidated it by hand in business intelligence tools, ran scenarios, built a deck, and presented it to the client.

Under the new arrangement, each major client account has a network of specialized Performance Agents for search and shopping, programmatic, social platforms, creative-asset diagnostics, and incrementality reads. An agent connects via MCP (Model Context Protocol) to the client's ad accounts and to JAKALA's geo-intelligence engine, flags anomalies, and proposes specific actions. Review, approval, and execution belong to a human pod. Amedeo Guffanti, who leads the Activation Business Line as Global Managing Director, said: "The agents do not replace planners. They turn every planner into a senior planner."